**A feature loop on GitHub Spec Kit, Ponytail and security skills**

GitHub Spec Kit, Ponytail and security skills together form the base of a feature loop that closes a staged project workflow for Claude. Three steps precede the loop. First, existing code is adapted or a technology stack is researched; second, deployment setup and cold start take place; third, the toolkit and agents are handled. This progression belongs to Aqua, the Claude marketplace plugin whose name stands for AI-powered Quality & Unified Application Engineering.